**Validating fields extracted with Claude citations**

The validation check is the last step in parsing a one-line-per-field response from the Claude API with citations enabled. It confirms that each requested field has a value and at least one citation. The check is needed because the API guarantees neither. This Python function takes the application's parsed results, keyed by field name, and returns the fields that fail:

```python
def incomplete_fields(fields, parsed):
    return [
        name for name in fields
        if not parsed.get(name, {}).get("value")
        or not parsed.get(name, {}).get("citations")
    ]
```